**`annotations` on MCP tools**

`annotations` is an optional field of a Model Context Protocol (MCP) tool definition that holds properties describing how the tool behaves. `readOnlyHint` and `idempotentHint` are two such annotations, and for tools from trusted servers they can help a client decide whether retrying a call is safe. The 2026-07-28 specification attaches a firm requirement: for trust & safety and security, clients MUST consider tool annotations untrusted unless they come from trusted servers.